**Attribution in Claude Code's `/usage` breakdown**

Attribution is one part of the plan usage breakdown that `/usage` shows in Claude Code on Pro, Max, Ultra, Team, and Enterprise plans. It assigns recent usage to skills, subagents, plugins, and individual MCP servers, giving each a percentage of the total. For an MCP server, the share includes only requests that consumed one of that server's tool results. Versions before v2.1.222 counted differently: once a server had been called a single time, every later request was attributed to it, which overstated its share.